**Q: Why is my new Claude widget waiting on permission, and can I wire two connectors into it?**

In Claude for iOS (custom widgets, beta on Pro, Max, and Ultra), a widget holds off until you tap "Allow" in the Claude app if it uses a connected app (a connector), your location, Claude, or an outside website. After you allow it, it can use those even when the app is closed.

As for two connectors, no: each widget gets one connected app. A scheduled task can combine content from more apps, so that's the route for multi-app content. You're responsible for following the terms of any service the widget uses, including its limits on automated access.